**Colors, fonts, spacing and components through Claude**

A Webflow site keeps its colors, fonts and spacing in variables. Managing those variables from a prompt, together with creating responsive pages and building components that can be reused, is the design side of what Claude can do on such a site. The Claude marketplace lists these abilities under the heading "Design and build" for the Webflow plugin.